**Q: I need to file an access request with our cloud team before the Claude key project. What should I ask them for?**

For Claude customer-managed encryption key (CMEK) setup with Azure Key Vault, request three things:

1. Permission to create keys in the vault and to assign RBAC roles on it.
2. Permission to create service principals in the Entra tenant. Application Administrator, Cloud Application Administrator, or an equivalent custom role provides this.
3. A diagnostic setting on the vault for the `AuditEvent` log category.

The third item is a vault configuration and not a permission, so make it a separate line in the ticket. Without that diagnostic setting, Anthropic's operations on your key leave no audit trail.